**How to Start Learning on Claude Academy**

Claude Academy is the generally available site that brings together courses, tutorials and completion badges for Claude and AI. These steps cover reaching it and deciding whether to sign in.

1. **Open the site.** Go to academy.claude.com in a web browser. If you have anthropic.com/learn saved as a bookmark, that address also gets you there, because it now redirects to Claude Academy.

2. **Browse the material.** Look through the courses and tutorials. Anyone can do this on the web without signing in, so you need no account for this step.

3. **Decide what you want recorded.** Browsing while signed out lets you see what is offered. Tracking your progress and earning completion badges both require that you sign in.

4. **Sign in if you want those features.** Select Sign in and use your Claude account.

The choice at step 3 comes down to your goal:

| Your goal | Sign-in needed? |
|---|---|
| Browse courses on the web | No |
| Browse tutorials on the web | No |
| Track your progress | Yes, with a Claude account |
| Earn completion badges | Yes, with a Claude account |

A learner who only wants to see which tutorials exist can stop after step 2. One who wants a completion badge has to continue through step 4.